**Can one reply credit both a preloaded page and a live lookup?**

*Our onboarding assistant always sends a cached welcome page, and sometimes Claude also runs our lookup tool. Will the answer's citations only cover one of those?*

They can cover both. The Claude Messages API accepts `search_result` blocks (your own content, labeled with a `source` and `title`) in two places: directly in a user message, or inside the `tool_result` that your custom tool returns. The two can share a conversation, and a single response from a supported model such as `claude-opus-5-6` can cite the cached page and the tool's result side by side. Citations are off by default, so set `"citations": {"enabled": true}` on every result. Managed Agents differs: it accepts `search_result` blocks only in tool results, and its `agent.message` events don't include citations.